# Design note: what an Inference hooks server may not see

An AI security server behind Inference hooks (Claude Enterprise) returns allow or deny for the inference requests behind a user's conversation or session. Its rules can only act on what Anthropic sends, so four boundaries shape the design.

**Content outside messages.** System prompts and tool definitions are never included. Material that a user supplies outside a message might go uninspected: saved preferences, project instructions, project documents and selected code are examples.

**Attachments.** A prompt frame, the payload for a `prompt` event, can contain an attachment's metadata and extracted text. Raw file and image bytes are absent, so a screenshot of a document or other image-only content passes prompt checks unexamined. For documents, the transcript might contain just the parts that Claude reads as text.

**claude.ai's own tools.** The **Validate tool calls** setting enables `tool_call` events, which fire before the tool calls in a response run. These events might skip some built-in tools, such as those that:

- list, search for or suggest connectors, plugins or skills
- suggest starting research or turning on web search
- search for other tools
- switch to a larger model
- end the chat
- give Claude the user's local time
- read the user's own past chats and saved memory

Skipped calls remain in the conversation with their results. They appear in that conversation's next `prompt` event, provided there is one.

**Voice mode.** Prompts and tool calls from voice reach the endpoint, apart from a small share of tool calls. Voice therefore needs another control alongside the hook. A denial there usually ends the call with a general error message, and the server's deny reason isn't displayed.